**The stop command found nothing**

An empty match while stopping a self-hosted Claude Managed Agents sandbox calls for a second look at the session ID and at the Docker host or Kubernetes namespace you're using. Confirm as well that the method fits your deployment. Kubernetes calls for deleting the session's pod and also stopping a `Terminating` pod of that session. With your own workers, the target is the container or VM running the session's tools. Docker Compose uses `docker kill` with a filter on the `cma-server.session` label:

```bash
docker kill $(docker ps -q --filter label=cma-server.session=sesn_local_011CZkZAtmR3yMPDzynEDxu7)
```